Suppose you understand that a planet moves faster near the sun but can't see why. Writing those two things in a message is enough context for Claude: the known part marks where not to start, and the confusing part becomes the center of what it draws. No files are involved. This is all it takes to get an inline visual, the diagram or interactive piece Claude builds inside its reply.